**Prompt caching under zero data retention**

Both forms of Claude prompt caching, automatic and explicit, are eligible for ZDR (zero data retention). The KV (key-value) cache representations and the cryptographic hashes of cached content live in memory only and are not stored at rest. Anthropic does not store the raw text of prompts or of Claude's responses, with exceptions: when a model's own data retention requirements apply, or where storage is needed to comply with law or combat misuse. Restrictions apply to Covered Models.